`"latest"` is one of two kinds of value that `version` accepts for a custom Agent Skill in the Claude Messages API `container`, and it always selects the most recent version. The other is an auto-generated ID such as `skver_01AbCdEfGhIjKlMnOpQrStUv`, which selects that exact version; the Python SDK returns it as `new_version.id` from `client.skills.versions.create`. With `"latest"`, a version uploaded by anyone in the workspace immediately changes what requests run.

```python
container = {
    "skills": [
        {
            "type": "custom",
            "skill_id": "skill_01AbCdEfGhIjKlMnOpQrStUv",
            "version": "latest",
        }
    ]
}
```